The `tags of one or more sessions` 503 is an `overloaded_error` from the Compliance API local session endpoints, returned when the API cannot read a session's tags.

```text
The tags of one or more sessions can't be read right now. Try again after the number of seconds in the `Retry-After` header.
```

Retry with exponential backoff, and make the wait at least as long as the `retry-after` header says. Keep your `page` cursor where it was.